**I set a service-account file for Vertex AI in Claude Desktop on 3P. When I open a Code session over SSH to our Linux box, where does it look for credentials?**

It looks on the remote host, at the matching spot under your home folder. When `inferenceVertexCredentialsFile` (the "GCP credentials file path" key, available since version 1.2581.0) is set, Code sessions over SSH to a Linux or macOS host use the file at the same place under the user's home folder there. If the JSON file sits at `keys/vertex.json` inside your home folder locally, the session uses `keys/vertex.json` inside your home folder on the host. One exception applies: if the file is not inside the home folder on your local computer, those SSH sessions need a launcher.